Two type names refuse to resolve in a C# data-cleaning agent after an upgrade: one from the bash tool's settings and one from the package settings. The developer assumes that they were deleted along with the other one-member enums.

They were renamed. C# SDK v13 (Claude API version `2026-10-21`) turns only required one-value properties into constants. An optional property, for example the beta `BetaManagedAgentsGlobToolConfigParams.Type`, holds on to its enum. Two enums in that optional group go by new names:

| v12 | v13 |
| --- | --- |
| `BetaManagedAgentsBashToolConfigParamsType` | `Anthropic.Models.Beta.Agents.Type` |
| `BetaPackagesType` | `Anthropic.Models.Beta.Environments.Type` |

Both new enums are called `Type` and differ by namespace, `Agents` for the first and `Environments` for the second. Replace each old name with its v13 counterpart.